The Chatbot API is the route for sending a scheduled Zoom Team Chat alert as a bot, as laid out in the team-chat skill of the partner-built Zoom plugin for Claude. It runs in three steps. A cron job, meaning a task run on a schedule, triggers first. Next the job requests a bot token, and finally it sends a message card.